The tradeoff chart that Claude draws in a Claude.ai chat, which shows several variables of a decision in one view, is not limited to grant planning. It works on any decision where a person is holding several variables and the options don't sort cleanly by one column. Staffing and roadmap priority are two examples. The user describes the tradeoffs they are trying to hold at once, and Claude gives the decision a visual shape.